After a merger, a logistics company finds its shipment-summary service split across clouds: one half calls Claude through Amazon Bedrock, the other through Microsoft Foundry. The architect wants a single way to dial token spending up or down and asks whether it is production-ready in both places.

The effort parameter, which controls how many tokens Claude spends on a response, is a stable feature on both. Its status is stable on each of these platforms:

- Claude API
- Amazon Bedrock, including bedrock-runtime
- Claude Platform on AWS
- Claude Models on Google Cloud, both Anthropic managed and Google managed
- Microsoft Foundry

In Messages API requests the level goes in `output_config.effort`, and the chosen model must be one that supports effort. The feature is also eligible for zero data retention (ZDR), with restrictions that apply to Covered Models.